**Personal sessions versus agent sessions in Claude Tag**

When a person direct-messages `@Claude`, the resulting session runs under that person's own account; Claude Tag calls this a personal session. Work that Claude does in a Slack channel happens in an agent session instead. The difference decides whether Claude can reach AWS through a connected IAM role: only agent sessions can use federated connections such as an AWS role connection, and personal sessions can't.